**Telling a misspelled tool from an app-less tool in the MCP Inspector CLI**

Exit `5` and exit `2` mean different things when a script probes a tool for an MCP App UI. Code `5` says the tool doesn't exist, which is what a mistyped name produces. Code `2` says the tool has no app, and `0` says it has one. If the probe itself fails because the `resourceUri` is malformed or the UI resource can't be read, the listing carries on and the problem appears in a field called `resourceError`. The MCP Inspector CLI behaves this way under its `--app-info` flag.